**Haven't visual no-code builders already solved automation for non-programmers? Why did Agemo think CodeWords was needed?**

Agemo's view is that they have not. Aymeric Zhuo, co-founder of the company behind the Claude-powered automation platform CodeWords, said that automation "still requires a technical mindset and has a high barrier to entry even with visual no-code builders." Anthropic's CodeWords case study made a related point: traditional automation platforms force users to think like programmers, mapping out logic flows and error handling manually. The study described operations teams, marketers and small business owners as often stuck choosing between expensive technical hires and abandoning automation altogether.